**Troubleshooting: ultrareview does not behave as expected in Claude Code**

Ultrareview is the deeper, cloud-run review that `/code-review ultra` starts in Claude Code. Plain `/code-review` is the local review that runs in your session.

*Symptom: `/code-review ultra` produced a local review.*
Check which provider the session uses. Amazon Bedrock, Google Cloud's Agent Platform, and Microsoft Foundry do not offer ultrareview. On those three providers, Claude Code responds to `/code-review ultra` by reviewing locally in your session, so the findings you see are not from the cloud review.

*Symptom: you can't run ultrareview at all.*
Start with authentication. Ultrareview needs a claude.ai account login, and that is only one of its requirements. Next, check your organization's configuration. Any one of these rules ultrareview out:

- Zero Data Retention is enabled.
- The HIPAA configuration is applied to Claude Code and Cowork.
- Customer-managed encryption keys (CMEK) are in use.

In these cases, review your changes locally:

```text
/code-review
```

The local command works on any plan.

*Symptom: you can't get the findings posted to the pull request.*
Two conditions apply. The review's target must be a pull request on `github.com`, and Claude Code must be v2.1.227 or later. When both hold, Claude can post the finished ultrareview findings to the PR as a comment, which appears from your own GitHub account. The `--post` flag, which has the same version requirement, preselects that choice in the launch dialog.